**How do I call the Zoom MCP setup skill? What goes after the command?**

In the partner-built Zoom plugin from Anthropic's knowledge-work-plugins repository, the setup-zoom-mcp skill runs as a slash command with this usage:

```text
/setup-zoom-mcp $ARGUMENTS
```

`$ARGUMENTS` stands for the text you type after the command name. The skill's argument hint says what belongs there: `"<AI workflow or MCP use case>"`. So you describe the AI workflow you want to run over Zoom data, or the MCP use case you have in mind, and Claude takes that description as the thing to plan. The skill then decides between MCP alone and a hybrid of MCP with the REST API.